An amateur astronomer's observing-log assistant reuses its ordinary reply limit when it asks the Claude API to condense many nights of notes. The responses arrive empty with `stop_reason: "max_tokens"`.

The summary is being cut off. On-demand compaction (beta `compact-2026-09-04`) returns no `compaction` block when that happens, so the compaction request needs its own output allowance of 16,000 tokens or more:

```json
"compaction": {"type": "summarize"},
"max_tokens": 16000
```

Streamed compaction requests at the higher effort levels call for more. The recommended `max_tokens` on a streamed request is 64,000 at `xhigh` effort, and the model's output limit at `max` effort. If the assistant streams its compaction request at `xhigh`, the developer should set 64,000. Even with these values, the code should check that a block came back before it drops any messages.